**Q: When does planning start for the MCP spec releases that come after March 2027?**

Two dates appear in the Model Context Protocol (MCP) roadmap updated 2026-11-16. Planning for the September 2027 specification release begins in late January 2027, and planning for the March 2028 release begins in late July 2027. Both releases follow the one targeted for March 30, 2027, which is the first on MCP's six-month release cycle. Planning for September 2027 therefore opens about two months before the March 2027 release is due, and planning for March 2028 opens before the September 2027 release. The roadmap describes current thinking, not firm commitments.